# Worked Example: One Claude Code Sandbox Setup in Three Permission Modes

Priya enables sandboxing in Claude Code, keeps a bare `Bash` ask rule (a rule that requests approval for the whole Bash tool), adds the ask rule `Bash(git push *)`, and sets this key:

```json
{
  "sandbox": {
    "autoAllowBashIfSandboxed": true
  }
}
```

**Manual mode.** Claude runs `npm test` inside the sandbox and no prompt appears, because the sandbox replaces the whole-tool prompt. Writing the rule as `Bash(*)` would give the same result. A `git push origin main` does prompt, since content-scoped ask rules still hold. A command she excluded from the sandbox prompts too, under the bare rule. Certain other sandboxed commands can also be sent through the regular permission flow.

**Plan mode.** The substitution is skipped. With her bare rule in place, every Bash command prompts, sandboxed read-only commands included, just as it would outside sandboxing. Had she no ask rule, the built-in read-only commands would run without prompting, and any other shell command would follow the regular permission flow while planning continues.

**Auto mode, v2.1.345 or later.** In this mode a classifier reviews actions in her place. `sandbox.autoAllowBashIfSandboxed` approves nothing here, so the bare rule applies to each Bash command, `npm test` among them. Priya wants the classifier to decide, so she deletes the bare rule and keeps only `Bash(git push *)`.